Global endpoint pricing and header-free search result content blocks were two cloud platform changes for Claude in late 2025. Anthropic introduced the first on September 29, 2025 for Amazon Bedrock and Vertex AI, and Claude API pricing was unaffected by it. The second followed on November 21, 2025, when search result content blocks became available on Amazon Bedrock with no beta header required.